Imagine that an agent working on a Claude app eval notices a script in the user's repository with the same name as the full report builder. It should not run that script. Report building happens each round without supervision, covered by approval the user gave earlier, and files in the working directory can be written silently. The Claude API skill's own directory sits outside the project, where writes still raise a permission prompt. For that reason `build-report.mjs` is executed only from the path shown as "Base directory for this skill", and is never copied into the project.